**An error that no server setting explains**

Owen, a contractor, is deploying a proxy for a client's Claude Code runners. He has rechecked ports and certificates twice, yet he keeps meeting an error that contains:

```text
is not available for organizations with restricted compliance settings
```

The cause lies with the organization and not with his machine. This error from the self-hosted Agent Proxy means that the organization's compliance settings don't allow the proxy. Examples include an organization that has HIPAA enabled, one that uses customer-managed encryption keys (CMEK), and one with FERPA settings.

The next step is to contact the organization's Anthropic account team. Owen should stop debugging the network and pass the exact error text to the client so that they can make that contact.